`message.content` can include compaction blocks when server-side compaction (beta `compact-2026-01-12`, edit type `compact_20260112`) is enabled on `client.beta.messages.tool_runner()` in the `anthropic` Python SDK 1.x. If a loop around the runner rebuilds the `messages` list itself, it must append that content in full, with the compaction blocks left in.